`default` and `slack_default` are two of the six settings levels listed under `items.sources.guest_policy` and `items.sources.instructions` in the Anthropic Terraform provider's `anthropic_beta_claude_tag_slack_workspaces` data source. A settings level is the place a setting's value comes from. The schema gives these two levels no nested fields. The remaining four, `slack_channel`, `slack_grid_channel`, `slack_parent_channel` and `slack_workspace`, each carry an identifier. The paths without fields are:

```
items.sources.guest_policy.default
items.sources.guest_policy.slack_default
items.sources.instructions.default
items.sources.instructions.slack_default
```